**For alerting: which status and error type do thinking-off mistakes produce on the Claude API? And why did a `between_tools` request get told "thinking is disabled"?**

Errors about turning off thinking are 400 responses of type `invalid_request_error`, so match on those.

As for the wording, "thinking is disabled" in these messages covers `"between_tools"`, the thinking-off value of Claude Sonnet 5.5, as well as `"disabled"`. A Claude Sonnet 5.5 request with `"between_tools"` and `xhigh` or `max` effort, for example, gets this message with the effort level filled in:

```text
output_config.effort '{level}' is not supported when thinking is disabled on this model. Use effort 'high' or below, or enable thinking.
```

The message describes that request correctly even though the word `disabled` never appears in it.